# Custom tools compared with computer use and browser use members in the Claude API

An application may handle its own custom tools, such as `get_weather`, as well as members of the computer use or browser use toolset, such as `screenshot` or `navigate`. Claude requests either kind with a `tool_use` block, and the application replies with a `tool_result` block. The two kinds differ in how the call is routed and in what the reply may hold.

| Question | Custom tool | Toolset member |
|---|---|---|
| Which fields select the handler? | `name` | `toolset_name` (`"computer"` or `"browser"`) together with `name`, which is the member being called |
| Does the result repeat `toolset_name`? | This rule concerns members. | Yes, with the same value. A result without it is rejected. |
| Which blocks may `content` list? | `text`, `image`, `document`, `search_result` | `text` and `image` only |
| Is there an exception? | `content` may also be a plain string, or be omitted for an empty result. | A browser use result may add one `browser_state` block, and the tab-management members return that block alone. |

A custom tool can therefore attach a document next to its text:

```json
{
  "type": "tool_result",
  "tool_use_id": "toolu_01",
  "content": [
    { "type": "text", "text": "The weather is" },
    {
      "type": "document",
      "source": { "type": "text", "media_type": "text/plain", "data": "15 degrees" }
    }
  ]
}
```

That `document` block isn't allowed in a member result. An image is allowed in both kinds, and here a computer use result carries one along with the echoed toolset:

```json
{
  "type": "tool_result",
  "tool_use_id": "toolu_02",
  "toolset_name": "computer",
  "content": [
    {
      "type": "image",
      "source": { "type": "base64", "media_type": "image/jpeg", "data": "/9j/4AAQSkZJRg..." }
    }
  ]
}
```